The path `https://platform.claude.com/docs/en/managed-agents/` is the home of the Claude Managed Agents documentation on platform.claude.com. An overview there lays out the product's high-level architecture, which consists of agents, sessions, environments and vaults, and shows how these fit together. Sessions, environments and vaults are also treated as separate topics under the same path, and the setup of agents gets its own treatment too.